**Choosing a Commercial Legal skill in Claude Cowork**

The Commercial Legal plugin is one of twelve practice-area plugins for legal teams. It covers vendor agreements, NDAs and SaaS subscriptions, measured against your sales-side or purchasing-side playbook. Beyond review, it tracks renewals and cancel-by deadlines before they're missed, routes escalations to the right approver, and translates reviews for business readers. Three of its skills match three different needs.

| Your need | Skill | What it does |
|---|---|---|
| Check a contract against your positions | `/review` | Reviews a vendor agreement, NDA or SaaS subscription against your playbook |
| Explain a review to a business colleague | `/stakeholder-summary` | Translates a contract review into a summary the business stakeholder will actually read |
| Describe how your team practices | `/cold-start-interview` | Interviews you to learn your commercial contracts practice, then writes your team practice profile |

**An NDA has just arrived.** Run `/review`. The skill is already structured to screen an NDA against your playbook and sort it green, yellow or red, so standard paper splits from the exceptions.

**The review is finished and a business stakeholder needs the result.** Choose `/stakeholder-summary`, which starts from the contract review and restates it for that reader.

**You want a written profile of your team's practice.** That is the job of `/cold-start-interview`.

**The plugin isn't offered to you.** This can happen when an admin manages plugins and hasn't made Commercial Legal available yet. NDA triage in Claude Cowork doesn't depend on it: a plain prompt asking Claude to check the NDA against each playbook criterion works without the plugin.